Coming from years of file-handling code in Java, a developer on a community-theater rehearsal scheduler expects every network call to force an error declaration into his method signatures. Calls to Claude force nothing, and he asks whether the library simply forgot.

The omission is deliberate: the Anthropic Java SDK doesn't use checked exceptions, the kind that the compiler makes callers catch or declare. Its reasoning has four parts. Checked exceptions are verbose to handle. They encourage error handling at the wrong level of abstraction, where nothing can be done about the error. They are tedious to propagate, and they work poorly with lambdas, both because of the function coloring problem. Checked exceptions are widely considered a mistake in Java, which is why Kotlin left them out. In the scheduler, he can put error handling in the layer that is able to react, such as the one that notifies the stage manager.